# How to Turn Handwritten Notes into a Printable Course Handout in Claude

These steps use a chat in the Claude app to produce typeset course materials in LaTeX, the markup language for mathematical documents.

**1. Gather the context.** Claude needs something to work from: photos of your handwritten notes or equations, or any relevant course materials that already exist. One typical pairing is handwritten notes as a JPEG and the class syllabus as a PDF.

**2. Upload the files.** There are two ways to do it. Click the (+) button in the chat bar and browse for the files, or drag them into the chat box area and drop them there.

**3. Describe the materials that you want.** Base the description on your notes and your course objectives. A math professor might write:

```
I'm a math professor converting my handwritten integration notes
into professional course materials. I have:

- Handwritten notes with equations
- A typed outline of topics

Craft a professional-looking LaTeX document, resembling a published
textbook page with colored boxes and precise equations, then convert
it to PDF.
```

This prompt states who is asking, what inputs exist, how the result should look and which format it should end in.

**4. Review the result.** Claude writes a complete LaTeX document that can be printed as a PDF. Expect professional formatting, formulas, colored boxes and student-ready typography. You can continue the same conversation to refine or expand the document.